**Getting TypeScript strict mode across a whole project in Claude Code**

A developer who wants Claude Code to use TypeScript strict mode throughout a project needs that instruction present in each conversation, not just in some of them. That requirement points to the one customization option that always loads. Writing the strict mode instruction in the project's CLAUDE.md file puts it in front of Claude every time.